After accepting a platform's enrollment link, an end customer may want to look up the user profile they connected to their Anthropic organization. The user profile, which the platform created to identify that customer on Claude requests, has no field saying it is linked, so the place to look is Anthropic's Verification Portal. The customer finds the profile there under **Linked accounts**.